A hobbyist is making a text adventure game in which Claude voices the innkeeper. The game code is ready for a first test, and she is clicking around looking for where the credential for her code comes from.

She needs a Developer API key, the secret that lets code call the Claude API, and it comes from the Claude Console:

1. Go to platform.claude.com and sign in, or create an account.
2. Open the API keys page at `platform.claude.com/keys/api-keys`.
3. Click **Create key**.
4. If the dialog first offers other ways to connect, click **Somewhere else**.

From there she names the key and chooses its settings. Her role must allow key creation for these steps to work. Once the Console displays the full key, she copies it right away, because it won't be displayed in full again.